**Comparison: four Claude healthcare case studies**

Anthropic summarizes four customer case studies on its healthcare solutions page for Claude. Two of the summaries report percentages and two describe a purpose without figures. All of the results below are as Anthropic summarizes them.

| Organization | Use of Claude | Figures in the summary |
|---|---|---|
| Banner Health | Tackling physician burnout with an AI platform it built | None |
| Qualified Health | Identifying patients who qualify for life-saving treatments | None |
| Elation Health | Chart review for primary care clinicians | Chart review time reduced by 61% |
| Carta Healthcare | Clinical data processing | Processing time reduced by 66%, with 99% accuracy |

The two quantified cases measure different tasks, so their percentages are not directly comparable. Elation Health's 61% is a cut in the time spent on chart review, which helps primary care clinicians give less time to documentation and more to patients. Carta Healthcare's 66% is a cut in clinical data processing time, and its summary is the only one of the four that includes an accuracy figure, 99%.

Banner Health and Qualified Health differ in whom they focus on. At Banner Health the concern is the physician: the organization is tackling burnout with Claude, and the AI platform it built is helping physicians focus on patient care. Qualified Health's case concerns the patient. It uses Claude to find people who qualify for life-saving treatments but would otherwise go undetected.